**Q: If my cancellation deadline lands on a Sunday, the renewal-tracker skill moves it to the Friday before rather than the Monday after. Have I got that right?**

You have. The business-day check in the renewal-tracker skill, part of the commercial-legal plugin in Anthropic's claude-for-legal repository, rolls a cancel-by date that falls on a Saturday or a Sunday back to Friday. A date that falls on a holiday in the jurisdiction of the contract's governing law rolls back to the prior business day. The skill's wording is "Roll BACK, never forward", and the reason it gives is that rolling forward means the notice arrives after the window has closed.